The "process completion problem" is a term in Anthropic's article "Building AI agents for financial services". It refers to the fact that financial workflows need more than information: they need actions taken across multiple systems to complete transactions and maintain compliance. The article says AI agents can bridge those gaps, and gives this as the reason the shift from traditional AI to agents is particularly significant for financial services.